**Q: If I bundle a script in a skill, Claude never has to read it, correct? It just runs it?**

Not always. The skill-creator guide in Anthropic's plugin-dev plugin says that scripts, the executable code kept in a skill's `scripts/` directory, may be executed without being loaded into context. It lists that as one of three benefits, together with being token efficient and being deterministic.

The guide attaches a caveat, though: Claude may still need to read a script for patching or for environment-specific adjustments. A file such as `scripts/rotate_pdf.py` can be run without its text entering the context window, but Claude may have to open it when the code needs a patch or has to be adapted to the environment it runs in.